**I've been doing content reviews for years, and I heard Devkind's Search Quality Rater plugin for Claude only looks at E-E-A-T and hands back a bare score. Is that right?**

Both parts are mistaken. Devkind's listing for Search Quality Rater in the Claude plugin marketplace names three things that the plugin covers from Google's Search Quality Rater Guidelines: E-E-A-T, Page Quality, and Needs Met ratings. E-E-A-T is therefore one item of three.

The output is also more than a bare score. The listing describes "structured scoring and cited rationale", meaning that the scores come in a structured form and the reasoning behind them is cited. The plugin is marked "Anthropic verified" in the marketplace.